**Decision guide: matching Claude Code's setup to the shape of a codebase**

Anthropic's article "How Claude Code works in large codebases" (May 14, 2026) found three recurring patterns in successful deployments: making the codebase navigable at scale, maintaining CLAUDE.md context files as model intelligence evolves, and assigning ownership for management and adoption. It also says that configuration depends heavily on codebase structure. The cases below apply that to navigability.

**If each service directory has its own test and build commands,** list them in that directory's CLAUDE.md file. Claude Code can then avoid the full suite after a one-service change, a run that causes timeouts and spends context on unrelated output.

**If the monorepo uses a compiled language with deep cross-directory dependencies,** expect per-subdirectory scoping to be harder. Project-specific build configurations may be required.

**If the code lacks a conventional directory structure,** add a codebase map. This is a lightweight markdown file at the repo root that names each top-level folder and describes its contents in one line, giving Claude a table of contents to scan before it opens files.

**If there are hundreds of top-level folders,** layer the map. The root file covers only the highest-level structure, and subdirectory CLAUDE.md files supply the next level of detail on demand as Claude moves through the tree.

**If the case is simpler,** @-mentioning the specific files or directories that Claude should reference can replace the map.

**If the codebase has hundreds of thousands of folders and millions of files, or is a legacy system on non-git version control,** Anthropic cautioned that even the hierarchical CLAUDE.md approach can break down. The article said later installments of the Claude Code at scale series would address those challenges.